**Who creates the signing secret for an MCP webhook**

A webhook subscription pointed at an endpoint that did not originate the signing secret fails verification by construction, and a legitimate gateway or receiver is ready for the first POST with no follow-up exchange. SEP-3415 (MCP Events extension, created 2026-10-05) gets both results by having the client, never the server, provide the secret. The accepted format is the prefix `whsec_` plus base64 of 24 to 64 bytes, and servers must refuse anything else. A CSPRNG is the recommended default generator for client SDKs. The mandatory field that carries the value is `delivery.secret`.